**Q: Can I use the claude-for-legal law-student plugin on a graded paper?**

Check first. For law students and recent graduates, the plugin's cold-start-interview skill tells Claude to give a one-time reminder: check your school's honor code and your professor's AI policy before using the plugin on any graded work. The skill's reasoning is that most schools distinguish study tools, which are fine, from help with exams or graded papers, which is often restricted or prohibited. It also describes the plugin as built for study, meaning drilling, outlining, IRAC practice and exam forecasting, and "not for producing work you turn in." If the rules are unclear, the skill's advice is "When in doubt, ask."